At a startup that makes home coffee grinders, Dev is the community manager. He has noticed that buyers compare products in discussion threads and customer reviews long before they visit the company's store. He wants to take part in those conversations and would like that work to count when AI tools cite sources.

The AirOps AI Marketing Platform lists a capability for this, which AirOps names "Engage key communities." AirOps describes it as: "Participate in forums, Reddit, and review sites to influence buyer journeys and AI citations." The description names three kinds of places and two purposes. One purpose is influencing the path that buyers take, and the other is influencing what AI cites. Dev should read this as AirOps' claim about its platform, which is powered by Claude and offered through the Claude Marketplace.